# What the extraction model changes in Contract Reasoning, and what it leaves alone

The sweep in Contract Reasoning, the contracts skill of Anthropic's Claude for Healthcare plugin, extracts cited findings from each contract, and its `--model` option overrides the model that does the reading. The skill's README recommends the strongest model available. Two properties of the results, however, come from the system's design rather than from that choice.

The first is citation checking. Whichever model produced a quote, the gate refuses it if it isn't in the document. Triggers in the database schema compare each exact citation with `documents.content` at the moment of insert, and a citation cannot be altered once stored. On that basis the README states that a fabricated verbatim quote "structurally cannot exist". A narrow class sits outside the substring check: `judged` citations, used for non-contiguous evidence such as table cells, are attested by the model and carry a recorded audit reference. The `citations.kind` field tells the two kinds apart.

The second is amendment-chain resolution, the test of whether an answer reports the current term rather than one that an amendment displaced. The authors measured it with the models labelled opus, fable, sonnet and haiku and concluded that it depends on architecture. Reading an amendment family in one extraction call, which the sweep does through `--groups`, gave every model a resolution rate of about 87–93% and a stale-term trap rate of 0–8%. Reading documents one at a time resolved just 53–64% of chains, and in 80–98% of the families with a displaced base term, that term was asserted anyway.